**Company, pipeline and position data in Breezy HR MCP**

*Question:* Setting applicants aside for a moment, what can Claude pull from Breezy about our company, our jobs and the hiring pipeline when we use Breezy HR MCP?

*Answer:* Six retrieval tools on the plugin's Claude marketplace listing cover that ground:

```
get_company
get_company_questionnaire
get_company_template
get_pipeline
get_position
get_position_custom_attributes
```

Three of them relate to the company: `get_company`, `get_company_questionnaire` and `get_company_template`. One, `get_pipeline`, is for pipeline data. Jobs are called positions in these tool names, and two tools retrieve their data: `get_position` and `get_position_custom_attributes`. They belong to the Breezy MCP server, which connects Claude directly to your Breezy Hire instance.